# How to Create a Claude API Service Account with curl

These steps use the Create Service Account endpoint, `POST /v1/organizations/service_accounts`, from the Claude API's beta organization (admin) endpoints. It adds a service account, a named non-human identity, to your organization.

**1. Get the right credential.** The endpoint needs an OAuth access token that carries the `org:admin` scope. You can obtain one by logging in:

```bash
ant auth login --scope org:admin
```

A workload identity federation rule is the other way to get such a token. An Admin API key does not work for this call.

**2. Send the request.**

```bash
curl https://api.anthropic.com/v1/organizations/service_accounts \
    -H 'Content-Type: application/json' \
    -H 'anthropic-version: 2026-10-21' \
    -H "Authorization: Bearer $ANTHROPIC_API_KEY" \
    -d '{
          "name": "ci-deploy-bot"
        }'
```

Despite its name, the variable `ANTHROPIC_API_KEY` has to hold the `org:admin`-scoped OAuth access token from step 1.

**3. Adjust the headers if needed.** The `anthropic-version` header, a string set here to `2026-10-21`, is optional. So is `anthropic-beta`, which takes an array of AnthropicBeta values and is absent from this request.

**4. Read the result.** A 200 response contains a `BetaServiceAccount` object. Its `id` looks like `svac_01SDCCSbTxrXDpWc1phhtcfK`, and its `type` is `"service_account"`. The object also has `name`, `description` and `organization_role`, followed by three pairs of fields that each combine a timestamp with an actor ID: `created_at` and `created_by_actor_id`, `updated_at` and `updated_by_actor_id`, and `archived_at` and `archived_by_actor_id`.